**Managing a research team's credits over time**

Collaborators join and leave a research program, and its leaders need to watch the team's API usage and keep it within Anthropic's policies. All three tasks are served by keeping the free credits under one Claude Console organization ID, which is how Anthropic allocates them to approved groups. A significant shift in what the group needs calls for an updated application, which opens a discussion about adjusting the allocation from the External Researcher Access Program for AI safety and alignment research.